Someone opening a hillclimb `report.html` from Claude Platform's eval tooling may want to know what data it came from and when. The grey header bar answers with the data directory's relative path (`path`, a string), a number in `n_files`, a sha256 over sorted (relpath, file-sha) pairs (`content_sha`, a string) and an ISO 8601 timestamp (`generated_at`, a string). These four values come from an optional top-level object in `state.json` called `source`.